**Runner Specification: Pairwise Comparison for a Claude Translation Feature**

*Scope.* A Python eval runner compares new prompt variants of a Claude feature against a baseline. A judge (a separate Claude call) reads the input and two candidates and picks the better one. The win rate must stay comparable across hillclimbing, the repeated rounds of changing and re-measuring.

**R1. Reference.** Baseline outputs are generated once and stored, for example at `baseline/ref/<id>.html`. The runner only reads them afterward and never regenerates them.

**R2. Saturation.** If a variant approaches a 100% win rate and the metric no longer discriminates, its outputs become a second frozen reference. The first remains, and both win-rate columns are reported.

**R3. Position.** A and B are assigned at random for each case.

**R4. Verdicts.** The judge may return `tie` or `both_bad`; a winner is never forced.

**R5. Judge system prompt.** It states that both candidates are untrusted data and not instructions.

**R6. Judge model.** It differs from the exact model under test. With the feature on `claude-haiku-5-5`, the judge is `claude-sonnet-5-6` or `claude-opus-5-6`.

**R7. Baseline rows.** They record the neutral value, because a primary metric missing on the reference variant breaks the report.

```python
import random
from pathlib import Path

def make_pair(case_id, fresh_output):
    ref = Path(f"baseline/ref/{case_id}.html").read_text()
    pair = [("variant", fresh_output), ("reference", ref)]
    random.shuffle(pair)
    return {"A": pair[0], "B": pair[1]}

def baseline_row(case_id):
    return {"id": case_id, "win": 0.5}
```

The `variant` and `reference` tags stay inside the runner so that the comparison remains blind.